How does an operator find out, without polling, that the refresh of an MCP OAuth vault credential has failed in Claude Managed Agents? Anthropic can POST a signed notification to a registered HTTPS endpoint when it happens. The event type to select in the Console, under Manage > Webhooks, is `vault_credential.refresh_failed`. An endpoint receives only the types it is subscribed to, so subscriptions to `vault_credential.created`, `vault_credential.archived` or `vault_credential.deleted` do not deliver it.